Hostname (SNI) allowlisting is the way to permit Claude Desktop on third-party (3P) through a corporate perimeter firewall. Allow HTTPS traffic by hostname; rules that match URL paths aren't required. For the hosts that Anthropic names explicitly for the app, such as `downloads.claude.ai`, the traffic is HTTPS on port 443 unless a host's entry says something different. Plugin updates over SSH are one such exception.